Counting members alone understates how many seats are in use when a Claude Enterprise plan has a finite pool of purchased seats, because unanswered invitations count too. That gap can explain a 400 from the Admin API on invite creation, which refuses the request when no seat is free and does not buy one. Capacity comes back after an invite is withdrawn or expires, or after a member is removed. The seat-holding status to look for is `pending`.